**The request size limit on Claude Models on Google Cloud (Anthropic managed)**

The request size limit is the exception to otherwise matching request behavior between this offering and the Claude API. It is lower on Claude Models on Google Cloud (Anthropic managed) for two kinds of request: Messages and Token Counting. Beyond the base URL, authentication and workspace differences, the request body, the response, streaming, and the `anthropic-version` and `anthropic-beta` headers all work as they do on the Claude API.